A low-code workflow tool at a wedding-planning agency presents an empty HTTP form with a URL box and rows for headers. The developer filling it in wants the latest Claude event in the organization and needs to know what belongs in each row.

For the Compliance API Activity Feed on `api.anthropic.com`, two header rows are needed. `x-api-key` holds the key, and `anthropic-version` holds `2026-10-21`. The equivalent cURL call is:

```bash
curl --fail-with-body -sS \
  "https://api.anthropic.com/v1/compliance/activities?limit=1" \
  -H "x-api-key: $ANTHROPIC_COMPLIANCE_ACCESS_KEY" \
  -H "anthropic-version: 2026-10-21"
```

The key is a Compliance Access Key or an Admin API key with the `read:compliance_activities` scope. The form would look different on Claude Models on Google Cloud (Anthropic managed) or Claude Platform on AWS. On those platforms, the request uses the platform's base URL and credentials instead of a key.